**Fields of a `hashicorp_vault` block**

A `secret_store` block with `type: hashicorp_vault` carries an `address` for the Vault, a `prefix` reserved for the self-hosted Claude Managed Agents server, and exactly one login method out of `approle`, `kubernetes` and `token_file`. The server then writes new vault credential secrets to that Vault. This example uses `approle` and leaves the other two methods commented out:

```yaml
secret_store:
  type: hashicorp_vault
  address: https://vault.internal:8200
  prefix: cma-server/prod/
  approle:
    role_id: <role-id>
    secret_id_file: /run/vault/secret-id
  #kubernetes: { role: cma-server }
  #token_file: /run/vault/token
```